**Larger units of work: how scope and duration are linked in Claude Fable 5**

The size of task that can be handed to a model in one piece depends on several abilities. Claude Fable 5 is generally more capable than prior models on almost all tasks, and its particular strength is end-to-end work on the scale of hours, days, or weeks of a person's time. That includes problems that earlier models found too ambiguous, too complex, or too long-running.

Persistence is one such ability. Measured against Claude Opus 4.8, Claude Fable 5 sustains productive output for longer, finishing multiday runs toward a goal with strong instruction retention. Delegation is another. Claude Fable 5 is significantly more dependable at dispatching and sustaining subagents that work in parallel, and it reliably maintains communication with long-running subagents and with peer agents.

Accuracy matters as much as endurance. When a complex problem is well specified, Claude Fable 5 has better first-shot correctness than Claude Opus 4.8, and early testers reported building in a single pass systems that once needed days of iteration. In code review and debugging, its bug-finding recall is noticeably higher, including searches across code bases and repository history. That comparison excludes the cybersecurity domains that the model's safety classifiers cover.

Work on this scale takes time. A hard task that involves collecting context, building, and self-verifying is especially likely to produce a long request at higher effort settings, where effort is the control that balances intelligence, latency, and cost. Teams adjusting to Claude Fable 5 find these longer default turns to be among the biggest changes.